**Keeping a Claude model migration inside `src/`**

*Our Managed Agents code lives under `src/`, and there's a pile of old experiments next to it that nobody should touch. Can I fence the upgrade in?*

Put the scope in the prompt you give the `claude-api` skill's `migrate` subcommand. A directory works:

```text
/claude-api migrate everything under src/ to the latest Claude Opus model
```

So do individual files:

```text
/claude-api migrate apps/api.py and apps/worker.py to the latest Claude Opus model
```

Should the scope be unclear, for instance because you named the target model and nothing else, the skill holds off on editing and asks first. Your choices are the entire working directory, a subdirectory, or a list of files. Code for Claude Managed Agents (beta) gets the same question as Messages API code.